Customer-managed encryption keys (CMEK) turn off Claude in Slack for a Claude Enterprise organization: Claude declines requests there, even if an admin turns the product on. CMEK also turns off Claude Security (beta), Claude smart reports, and Claude Code contribution metrics from GitHub (beta). Those three stay off regardless of the organization's settings.